A build agent that Kwame runs sometimes kicks off long shell commands and helper agents that keep working on the side. He wants his console to list each job as it begins.

The Python Agent SDK announces these jobs with `TaskStartedMessage`, a subclass of `SystemMessage` emitted when a background task starts. A background task is anything tracked outside the main turn. Examples include a backgrounded Bash command, a Monitor watch, a subagent spawned via the Agent tool, and a remote agent.

```python
def announce(message):  # message is a TaskStartedMessage
    print("Started:", message.task_id, message.description)
```

Kwame had assumed from the name that the message concerned only the tool once called `Task`. The naming is unrelated to the `Task`-to-`Agent` tool rename, and the message covers background Bash commands as much as subagents.